Before planning a reporting script for Claude Code usage, an administrator should check which platform the organization is on. With Claude Platform on AWS, the figures are found in the Claude Console, on the **Usage** page. With the Claude API, daily usage and productivity metrics can be pulled programmatically, and the interface for doing so is the Claude Code Analytics API.